**My audit script treats `warn` as "the scanner only raised a warning." That's safe, right?**

That assumption is too narrow. In the Claude Enterprise Plugins API, a `warn` assessment in a plugin version's `content_scan` (the result of the organization's content scan) has two possible meanings. It is either an actual warning, or a failed scan that someone allowed in claude.ai, which organization owners and members whose custom role can manage Libraries can do. Nothing in the response marks the version as allowed, so your script should treat both readings as possible.

The act of allowing leaves no trace on real warnings either. When a version's scan already reads `warn` and someone allows it, its `content_scan` stays unchanged.